Responses that ran 25–35 percent longer and cost 15–25 percent more on legal and research tasks were the price Anthropic measured for fuller legal work from Claude Opus 5.6. The cause was a system prompt instruction telling the model to set no length target and never to shorten work by leaving points out. Given that expense, the full-detail text suits applications that need more detail and is not a standard addition.